Preserved thinking, which determines whether Claude can use a thinking block sent back from an earlier turn, is a stable feature. Supported models are `claude-haiku-5-5`, `claude-sonnet-5-5`, `claude-sonnet-5-6`, `claude-opus-5-5`, `claude-opus-5-6`, `claude-mythos-5-1`, `claude-mythos-5-2`, `claude-fable-5-1` and `claude-fable-5-2`. It is stable on the Claude API, Amazon Bedrock, Amazon Bedrock (bedrock-runtime), Claude Platform on AWS, Claude Models on Google Cloud (Anthropic managed), Claude Models on Google Cloud (Google managed) and Microsoft Foundry.